A tabletop game studio uses a Claude agent to draft rulebook chapters. After a dropped connection, its C# desktop tool has a gap in what it knows about the run, and the developer expects to write a second parser for past activity.

Claude Managed Agents keeps an event history for each session, and the C# SDK reads it through the beta events resource:

```csharp
var events = client.Beta.Sessions.Events;
var history = (await events.List(session.ID)).Paginate();
```

No second parser is needed, because history items carry the same `.Value` types as streamed events. An agent message is a `BetaManagedAgentsAgentMessageEvent` and an idle status is a `BetaManagedAgentsSessionStatusIdleEvent`, whether it arrived live or came from `List`. The studio's tool can match on those types in both places. The history fills the gap that a fresh stream leaves, since a stream delivers only later events.